A Claude for Work plan account, on either a Team or an Enterprise plan, is used under the agreement between Anthropic and the member's organization. That agreement governs the member's use of the account. Members who want to know its details should contact their Primary Owner, the person the organization has designated to manage Work accounts and their data.